**Getting good with AI is just a matter of hands-on skill, right? I assumed that practice was all it took.**

Practical skill is only half of it, according to Claude Academy's "AI Fluency: Framework & Foundations" course. The course holds that effective AI collaboration requires two things: practical skills, and a fundamental shift in how people think about working with AI. Practice still matters, and learners work directly with a language model throughout the course. The second requirement matches the course's aim of giving learners a lasting framework for thoughtful AI interaction that goes beyond simple, temporary tips and tricks.